**One call per piece of content**

An ad creative combines copy and an image, yet a rule engine can only work with typed values such as `disclaimer_present` (boolean) or `text_coverage` (low, medium or high). In the Claude Cookbook's content moderation pipeline, from "Content policy enforcement with Claude", one Claude call per item bridges that gap by reading text and image together and returning schema-defined fields through structured outputs. The stage responsible is named the extractor.